Every quarter Fatima, an engineering director and Owner on an Enterprise plan, scrolls through GitHub tagging the pull requests she thinks involved Claude Code. Her tags depend on whatever developers happened to mention.

Contribution metrics, in public beta for Team and Enterprise organizations on GitHub Cloud, do this matching by correlating Claude Code session activity with GitHub commits and pull requests. Once enabled, they add three metrics to the Claude Code analytics dashboard:

1. **Pull requests merged:** total PRs merged with and without Claude Code assistance, at organization and user level.
2. **Lines of code committed:** total lines committed with and without Claude Code assistance, also at both levels.
3. **Pull requests opened per user:** individual PR activity across the team.

Console users and organizations with zero data retention (ZDR) enabled for Claude Code can't use the feature.